"Getting Started with Claude Design", Anthropic's on-demand webinar, includes a live workflow under the topic "How to go from brief to final export." The workflow starts from an outline and ends with an export. PowerPoint and Google Slides are the two destinations named, and the webinar's page adds "your tool of choice" as a third option. Claude Design is Anthropic's product for building decks, one-pagers and prototypes.